Mateus maintains a web app whose build tooling is a little unusual, and he wonders whether Claude can suggest automatic checks for it or only for the popular tools.

The claude-code-setup plugin, in the GitHub repository anthropics/claude-plugins-official, contains the claude-automation-recommender skill. That skill includes a reference file, `references/hooks-patterns.md`, which maps files detected in a codebase to recommended Claude Code hooks, meaning commands that run automatically in response to Claude Code events. A `go.mod` file, for example, points to a gofmt hook.

The reference calls its entries common patterns, and it tells Claude to use web search to find hooks for tools or frameworks it does not list, so Mateus's tooling is not ruled out. He can ask "what hooks should I use?" The skill is read-only: it analyzes the project and does not modify files.